**My Python Agent SDK script dies on Linux with `Argument list too long` after I made the system prompt much bigger. Is the API rejecting it?**

The API never sees it. The SDK passes a string `system_prompt` on the argv of the Claude Code CLI subprocess, so operating system command-line limits apply before any API request is sent. On Linux, one argument longer than roughly 128 KB fails at process spawn with that exact error. Windows caps the entire command line at roughly 32 KB, so the string form breaks at a smaller size there.

Move the prompt into a file and use the `SystemPromptFile` form, which maps to the `--system-prompt-file` flag:

```python
from claude_agent_sdk import ClaudeAgentOptions

options = ClaudeAgentOptions(
    system_prompt={"type": "file", "path": "system_prompt.txt"},
)
```